**Q: What does the single-agent-loop-kit count as an "unclear" fold result?**

Anthropic's single-agent-loop-kit uses that label for a specific case. After a subagent has been folded into the main agent as a skill and tools, the result is unclear when the new variant is worse by a single rep (one repeated run of a task) on a task the fold should not touch, and the trace shows no cause. The recommendation in that case is more reps, as "When a result is unclear" in the kit's `SKILL.md` describes. The agent recommends this at the check-in, and the person makes the call.